Every time someone at a veterinary clinic software company edits the appointment-import procedure in Git, a cron job zips the folder and uploads it again so that the agent sees the change. Claude Managed Agents (beta, header `managed-agents-2026-04-01`) can drop that job. Written as skills, which are folders of instructions and supporting files, the procedures can stay in the repository's root `.claude/skills` directory. When a session mounts the repository through a `github_repository` resource, the platform scans that directory at session start and makes each skill it finds available to the agent. Nothing is uploaded, and nothing goes in the agent's `skills` array.

The platform loads these skills without a review step, so mount only repositories you trust. Discovery runs in cloud sandboxes, because self-hosted sandboxes don't support GitHub repository resources. On Amazon Bedrock, agents get skills from folders instead, without a GitHub repository.